# Questions and Answers: Token Budgets Versus Adaptive Thinking in Java

*For developers who call the Claude API through the Java SDK. "Thinking" is reasoning that the model performs while producing a response.*

**Should new code set a number of thinking tokens?**
Not for Claude 4.6 and later. Adaptive thinking is the recommended mode for Fable / Mythos 5, 5.1 and 5.2, Opus 4.6+ and Sonnet 4.6+. In this mode Claude judges dynamically whether to think and for how long.

**Does the adaptive config need to be wrapped in a union type first?**
It does not. `MessageCreateParams.Builder` has an overload that accepts `ThinkingConfigAdaptive` as is:

```java
import com.anthropic.models.messages.MessageCreateParams;
import com.anthropic.models.messages.ThinkingConfigAdaptive;

MessageCreateParams params = MessageCreateParams.builder()
    .model("claude-opus-5-6")
    .maxTokens(16000L)
    .thinking(ThinkingConfigAdaptive.builder().build())
    .addUserMessage("Plan a three-step database migration.")
    .build();
```

**What happens to existing code that calls `budgetTokens(N)`?**
The outcome depends on the model. On Fable / Mythos 5, 5.1 and 5.2, Opus 4.7+ and Sonnet 5+, `ThinkingConfigEnabled.builder().budgetTokens(N)` has been removed, and the API answers with a 400. On Opus 4.6 and Sonnet 4.6 it is deprecated. Both groups should use adaptive thinking.

**Is a fixed budget ever correct?**
Yes, on models older than 4.6, where this builder call turns thinking on:

```java
.maxTokens(16000L)
.thinking(ThinkingConfigEnabled.builder().budgetTokens(4096).build())
```

**Which budget values are valid on those older models?**
The smallest permitted budget is 1024 tokens, and the budget has to stay strictly below `maxTokens`. With `maxTokens` at 16000, a budget of 4096 qualifies, while 512 is too small and 16000 is too large.